Managed Agents vaults, which hold per-user credentials that sessions reference by ID, have beta status and use the beta header `managed-agents-2026-04-01`. Three platforms offer them: the Claude API, Claude Platform on AWS, and Claude Models on Google Cloud (Anthropic managed). On each of the three the availability is beta. Supported models include `claude-opus-5-6`, `claude-sonnet-5-6`, `claude-haiku-5-5` and `claude-fable-5-2`, among others.